"What if it goes public before I've read it?" asks the director of a community theater, who is hiring a stage manager and wants to check every line before candidates see the ad.

LinkedIn Hiring Pro, the Claude marketplace plugin that helps eligible LinkedIn members post one free job, puts a review step before posting. After Claude drafts the job description, LinkedIn opens an interactive review. That review shows two things: the complete job and the applicable Jobs Terms. Nothing is posted until the user selects "Agree and post."

The director can therefore let Claude write the draft, read the full job in LinkedIn's review, and look over the Jobs Terms that apply. The job stays unposted for as long as she has not selected "Agree and post."